**When evidence and advice disagree**

An executor model on the Claude API may hold findings that conflict with what its advisor model recommends. Quietly changing course risks the wrong branch, which costs more than asking again: "I found X, you suggest Y, which constraint breaks the tie?" Departing from advice is justified by an empirical failure or by contrary primary-source evidence, such as what a file says. A green self-test only suggests that the test misses what the advice is checking; otherwise the advice gets serious weight. Anthropic's suggested advice-handling prompt for the advisor tool (beta header `advisor-tool-2026-03-01`) sets out this behavior.